**What to leave out of `messages` when resuming a paused Claude turn**

When building the request that resumes a paused turn on the Claude API, the partial block that the paused response displayed does not belong in `messages`. It was returned so that the developer could look at it, and the resuming code does not have to read it. In the Resumable Messages beta, these items, whose types begin with `incomplete_`, arrive in the field named `incomplete_content`.